Plintify, a Claude plugin for Italian construction documentation, includes a connector that shares its name and connects to app.plintify.com. Alongside the connector, its Claude marketplace listing shows skills including capitolato (tender specifications), chiusura-cantiere (site closure), computo (bills of quantities), cronoprogramma (works schedule), dati-dello-studio (reading the firm's data) and nuovi-prezzi (new prices set during the works).